Rows made of empty cells shrink to almost nothing when they size themselves, so any row meant for handwriting needs an explicit height. The figures are roughly 1.5 inches for a cell a student fills in, as much as 2 inches for the youngest writers, and 1+ inches per row on the teacher's observation grid. That grid begins on its own page, which its rows share among them. Claude takes these heights from `claude-artifact.md`, the Design canvas guide in the `k12-lesson-plan-creation` skill of the anthropics/k12-teacher-skills repository.